The token is the right one, yet a boat-rental company's link between Claude and its fleet calendar still logs `invalid credential`. The developer has confirmed that the connect token doesn't belong to another tunnel and needs other suspects.

The tunnel client of an MCP tunnel in Claude Enterprise logs this message for four further causes:

* **Wrong tunnel ID:** The configured ID differs from the tunnel's page in claude.ai, so she corrects it.
* **Archived tunnel:** Archiving is permanent, so she creates a new tunnel with the Helm or Docker Compose setup.
* **Research preview tunnel for chart 2 or earlier:** It is marked "This is a beta tunnel", and she follows the procedure for upgrading from research preview.
* **A plan or compliance configuration that rules out tunnels:** She contacts her Anthropic account team.